Mateo builds a Claude Code mod that reviews recipes for a cooking site. He splits his reference material into five parts (units, ingredients, tone, formatting, and examples) and marks each part for caching. Now the model never answers, and the call doesn't throw.

A `$.model.complete` request can have up to four cache breakpoints, which a mod sets by adding `cache: true` to a text block. The Claude API accepts no more than four, and one more comes back as an `api-error` in `r.reason`, with `r.isAnswered` set to `false`.

The cache covers the prefix of the request up to a breakpoint, so Mateo can mark only the last static block:

```javascript
prompt: [
  { text: UNITS }, { text: INGREDIENTS }, { text: TONE }, { text: FORMAT },
  { text: EXAMPLES, cache: true },
  { text: e.args },
]
```

The uppercase names are his own strings, and block arrays need Claude Code v2.1.292 or later.